**Deciding centrally which agents may reach an MCP server**

Some organizations want an identity provider to determine which Claude Managed Agents receive access when agents authenticate as themselves. That option exists in beta alongside workload authorization grants, the feature behind `wag` vault credentials, which is itself a beta available by request. The route to setup details is the access request: mention the identity provider you use when submitting it for your organization.